`env -u ANTHROPIC_BASE_URL ant auth logout` is the safe way to sign out of the Anthropic CLI (`ant`). Logout deletes the active profile's tokens, and `--all` deletes every profile. From `ant` 2.9.0 it revokes the tokens too, at the profile's saved `base_url` or else at `ANTHROPIC_BASE_URL`. Without the `env -u` prefix, a proxy or gateway named in that variable gets the tokens. PowerShell lacks `env`, so open a new window and run the line below, which clears the variable in that window:

```powershell
$env:ANTHROPIC_BASE_URL = $null; ant auth logout
```